Japanese and Arabic text fills a translation agency's Cowork sessions, and the developer of its job-history browser has written code to guess where long strings were chopped and to clean up half-written characters. Neither step is needed with the Compliance API's local session messages endpoint (Claude Enterprise, sessions on users' machines).

A tool input or result cut by a byte cap ends on a character boundary. A notice is appended inside the string, such as `…[truncated; pass tool_result_max_bytes=-1 for the server max]`, and the block has `"truncated": true`.

Blocks of type `text`, with the fields `text` and `truncated`, follow a different rule. Their cap is fixed at the server maximum of about 1 MiB, and no parameter raises it, so refetching will not recover the rest of an enormous pasted document. A `text` block at that bound also carries `"truncated": true`.